An owner whose ledger connector is live should be asked only for the locale details that the connector does not expose. Skills in Anthropic's Small Business plugin therefore look up country, currency and financial year end first: `get_organization` in Zoho Books, `ns_getSubsidiaries` in NetSuite, `myob_get_financial_year_dates` in MYOB, `company_info` in QuickBooks, and both `get_organisation_info` and `get_organisation_financial_year` in Xero. The field names are not the same from one connector to the next. This ledger-first order comes from the plugin's currency and locale rule, `small-business/shared/currency-and-locale.md`.